A plugin that exists only on your Claude account can't go straight into Anthropic's directory. You might describe a workflow to Claude in claude.ai or the Claude desktop app, select **Save plugin**, and then use the result in your chats, yet that saved copy is still not submittable as it stands. The reason is where listings come from: the directory reads each plugin from a GitHub repository. Plugins made with Create with Claude live on the account instead, so their files have to reach GitHub before a submission is possible.